The content-creation skill of Anthropic's marketing plugin gives sample calls to action sorted by five contexts. For blog posts it offers "Subscribe for weekly insights". Landing pages get "Start free trial", "Get a demo" or "See pricing". An email example is "Claim your spot". Social media samples include "Save this for later" and "Link in bio", and a case study might use "Talk to our team".